Stage managers at a theater copy lighting-cue data out of an in-house system and paste it into prompts for a Claude agent. The system already speaks MCP, but it is reachable only on the building's network, right next to the machine that runs the agent's commands.

With self-hosted sandboxes in Claude Managed Agents, a beta feature that requires the `managed-agents-2026-04-01` header, the worker is your process that executes tool calls and posts results back. That worker can serve custom tools that you provide, including the tools of an MCP server inside your own network.

The theater's developer wraps the cue server as custom tools and has the worker serve them, which ends the copy-and-paste routine. MCP tunnels, which control how Anthropic reaches MCP servers in your network, are an independent option, and wrapping the server lets the theater skip the tunnel.